**Meeting minutes: scoping our Claude Tag admin service**

*Present: platform lead, TypeScript developer, Go developer, Slack administrator.*

**1. What the service covers.** The Claude Tag API manages Claude Tag in Slack and is in beta for Claude Enterprise organizations such as ours. The Slack administrator asked whether the service could connect the new subsidiary's Slack workspace. It can't: connecting or disconnecting a Slack workspace or an Enterprise Grid happens in claude.ai, as does changing the organization's Slack defaults on the **Slack** page in Claude Tag settings.

**2. Items struck from the backlog.** Three more tickets were closed because those tasks also stay in claude.ai:

- deleting a Claude Tag Bundle
- managing Claude Tag spend limits
- changing a Claude Tag setting that isn't among the API's six settings

**3. Clients.** The web dashboard is TypeScript and calls `client.beta.organization.claudeTag`. The Go worker uses `client.Beta.Organization.ClaudeTag`, the spelling that C# shares. One-off checks go through the `ant` CLI under `ant beta:organization:claude-tag`. Nobody writes header code, since the SDK and the CLI send `anthropic-version` and `anthropic-beta` themselves.

**4. Scopes.** An Enterprise Admin API key reaches this API through `read:claude_tag`, `write:claude_tag`, or both, and through no other scope. The dashboard makes only `GET` calls and needs the read scope. The Go developer proposed a write-only key for the worker, noting that the response to a change includes the changed resource even for such a key. The lead pointed out that the worker lists resources before it sends `POST` and `DELETE` requests, and the write scope grants no reads.

**Decision.** The dashboard key gets `read:claude_tag`, and the worker key gets both scopes.